The `read_page` member of Claude's browser use tool is answered with a text block in which every element carries a reference. Your application's result might contain these lines:

```text
link "Documentation" [ref_1]
link "Getting started" [ref_2]
textbox "Search docs" [ref_3]
button "Search" [ref_4]
link "Pricing" [ref_5]
```

Holding those references, a model such as `claude-opus-5-6` can click an element on its next turn without first locating it in a screenshot.